`agent.py` in the "Ship Your First Managed Agent" workshop (anthropics/cwc-workshops) holds stub functions grouped into four parts, each unfinished one doing this:

```python
raise NotImplementedError
```

The comments on these stubs give the exact call shapes and the values that cannot be looked up: model constants, mount paths and the beta header. AGENTS.md tells the coding agent to use them as written and to implement only the requested part's functions, plus the small additions that the comments name in earlier functions: the roster in `setup_agent()`, the memory resources in `start_session()`, and the second skill.